# Design note: adopting the Anthropic SDK for Rust in a service

**Context.** Our Rust service needs to call the Claude API. The proposal is to use the Anthropic SDK for Rust, which is distributed on crates.io under the name `anthropic` and has been developed and maintained by Anthropic as of version 0.1.0.

**Maturity.** The SDK is in public beta, so it counts as pre-release software. Breaking changes may arrive as development continues, and they can require updates to our code. We will test each new SDK version before adopting it and reserve time for such updates.

**Terms.** Two separate sets of terms apply. The SDK code is licensed under the Apache License, Version 2.0. Use of the Claude API itself is governed by our agreement with Anthropic, so the Apache license on the library does not set the terms for the API calls that we make with it.

**Build and runtime environment.** Developer machines and build images need Rust 1.94.1 or newer, plus a C compiler, because the default TLS library requires one. The service must run a tokio runtime for the SDK's default HTTP client.

**Feedback path.** When we hit a bug, want a feature, or have a suggestion or a general comment, we file an issue in the GitHub repository `anthropics/anthropic-sdk-rust`. Anthropic invites this feedback during the beta.

**Decision.** We adopt the Anthropic SDK for Rust at version 0.1.0 or later, with the understanding that its interface may still change during the public beta.